**The `error` parameter and `access_denied`**

`error` on a Sign in with Claude (beta) callback means the sign-in produced no code. Stop there and let the user know that signing in didn't complete. The value `access_denied` has two causes: the user declined, or the user can't approve the request. An app therefore shouldn't treat it as proof of a refusal. In Python, with the callback's query parameters in `params` and after `state` and `iss` have passed:

```python
if "error" in params:  # for example access_denied
    raise PermissionError(params["error"])
```